One representative day of traffic records can show how often a Claude API application hits the prompt cache, how its tokens split between input and output, and what thinking tokens account for. Getting these answers costs nothing in API calls, because the data was captured when the requests originally ran. The condition is that the application already stores usage for every request. That is why a cost analysis asks early whether the app logs `response.usage`.